**DirectoryAdded hook never fires with `--add-dir`**

*I launch Claude Code with `--add-dir` and my DirectoryAdded hook stays silent. Bug?*

That is expected. The DirectoryAdded event covers directories added mid-session, through the `/add-dir` command or an SDK client's `register_repo_root` control request. Claude Code skips the event in three situations:

* The directory came from the `--add-dir` startup flag. The SessionStart event covers these, so use a SessionStart hook for them.
* You added it on the Workspace tab of `/permissions`.
* The directory is already a working directory, or sits inside one.

The third case applies to `/add-dir` as well: pointing it at a subfolder of your current project won't run the hook.